A developer of a farm-equipment service app wants to verify that her self-hosted Claude Managed Agents server can reach its secret manager, and her first idea is to run the check from her laptop. The `validate-store` command, which creates, reads and deletes a test secret under the server's name prefix, should run where the server runs, with the server's environment.

With Docker Compose, that means the server's container:

```bash
docker compose exec cma-server /opt/cma-server/bin/linux_amd64/cma-server validate-store -config /etc/cma-server/config.yaml
```

On Arm, `linux_arm64` replaces `linux_amd64` in the path. For a server installed directly on a host, the command is shorter:

```bash
./cma-server validate-store -config /etc/cma-server/config.yaml
```

On Kubernetes, she runs the same command as a Job under the server's service account. In each case, success is a final line that says `pass` and exit code `0`.